Live preview events on a Claude Managed Agents session stream carry no `id` field. A consumer that deduplicates by event ID has nothing to key them on, so it skips them before the lookup. In this TypeScript loop, `stream` comes from `client.beta.sessions.events.stream(session.id)`, `seenEventIds` is a set of handled IDs, and `handle` is application code:

```ts
for await (const event of stream) {
  if (!('id' in event)) continue
  if (!seenEventIds.has(event.id)) {
    seenEventIds.add(event.id)
    handle(event)
  }
  if (event.type === 'session.status_terminated') break
  if (event.type === 'session.status_idle' && event.stop_reason.type !== 'requires_action') break
}
```